# Troubleshooting: a webhook event never reaches Claude Code

This entry covers a custom channel, an MCP server that pushes events into a Claude Code session (research preview). The server here is named `webhook`, listens on a local port, and refuses requests with a non-local `Host` or any `Origin` header. Match your symptom to its fix.

**The session shows "blocked by org policy".**
Your organization admin needs to enable channels first. Team and Enterprise organizations must turn them on explicitly.

**`curl` succeeds, yet Claude sees nothing.**
Type `/mcp` in the session and read the server's status. When it says `failed`, the usual cause is a dependency or import error in the server file. The stderr trace is available after a restart in debug mode:

```bash
claude --debug --dangerously-load-development-channels server:webhook
```

Then open the log at `~/.claude/debug/<session-id>.txt`.

**`curl` reports "connection refused".**
Two causes are possible: the port isn't bound yet, or a stale process left from an earlier run is holding it. Running `lsof -i :<port>` reveals what is listening. If it is a leftover, `kill` it, and only then restart the session.

**`curl` prints `forbidden`.**
The server itself rejected the request with this TypeScript check in its Bun `fetch` handler:

```ts
const local = /^(localhost|127\.0\.0\.1)(:\d+)?$/i.test(req.headers.get('host') ?? '')
if (!local || req.headers.has('origin')) return new Response('forbidden', { status: 403 })
```

Only a `Host` of `localhost` or `127.0.0.1` passes, and only without an `Origin` header. Resend the request to `localhost` on your port and leave `Origin` off.